Before recommending an add-on to the sales team, an operations analyst likes to write down exactly which actions it gives Claude. This week he is looking at the plugin that lets people analyze business data from hundreds of sources inside Claude.

That plugin is Coupler.io, and its Claude marketplace page has a list headed "Tools" with four entries:

- `get-data`
- `get-schema`
- `list-dataflows`
- `get-dataflow`

Three of the names begin with `get-` and one begins with `list-`. Two of them, `list-dataflows` and `get-dataflow`, carry the term data flow in their names, and Coupler.io data flows are what the plugin connects to so that marketing, financial, sales and e-commerce data can be analyzed within Claude. The analyst records all four names in his notes for the team.